A webinar-summary service has six Claude API workspaces and assumes that signing Anthropic's agreement will affect only the one it named "qualified-clients." Its developer intends to sort out the other five later.

The reach is much wider. For an organization with Legacy ZDR (zero data retention), accepting the Platform Zero Data Retention terms in the Verification Portal gives its workspaces ZDR access to the models that the terms cover. Once access is on, it applies to every workspace without 30-day retention in the organization that serves the end customers (the service's client companies). The Default Workspace is included.

Any of those workspaces that carries ineligible clients would therefore give them ZDR. The developer sets up a workspace with 30-day retention for end customers who aren't eligible before sending their requests to the covered models.